A developer building an app for a travel agency had two screens with different needs. On the quote screen, the assistant should always use the fare lookup. On the general chat screen, he was happy for it to decide what to use. Forced tool use, a feature that Anthropic included when tool use became generally available for the Claude 3 models on May 30, 2024, covers both cases. Tool use is Claude's ability to interact with external tools and APIs, and forced tool use allows developers to instruct Claude on tool selection. A developer can specify which tools Claude should use or leave the choice with Claude. He could therefore name the fare lookup for one screen and leave the other open. Anthropic said this helps create more targeted and efficient applications.